**Per-role directories in commerce-agents**

In anthropics/commerce-agents, each role (the shopping agent and the merchant agent) has a `skills/` folder with five flows, and every flow has one `SKILL.md`. Each role also has one directory per path. `runtime-messages-api/` is where `ShoppingAgent`, `MerchantAgent` and the merchant analysis delegate are kept. `runtime-agent-sdk/` expresses each agent as `ClaudeAgentOptions` and includes a console. `managed-agents/` holds the manifest directory, which contains the derived `system.md`, and the role's MCP server.